**Every tool I've written for the Claude API needed a name, a description and a JSON Schema. I assume code execution needs a schema with a `code` string property. Right?**

That rule covers user-defined tools, the ones your application executes itself. The code execution tool is server-side and requires no schema, so there are no properties to describe. Declare it as an entry in the request's `tools` array with just a type and a name:

```json
{
  "type": "code_execution_20260120",
  "name": "code_execution"
}
```

The `type` value is `code_execution_20260120` and the `name` value is `code_execution`. With that entry in place, Claude can run code in a sandboxed container on Anthropic's infrastructure.